The bot at a small events company announced the wrong room for a workshop in Zoom chat, then posted a duplicate. The developer on call has to correct the first message and remove the second.

Both fixes go through one path template in the Zoom Chatbot API, `/im/chat/messages/{message_id}`, where `{message_id}` is replaced with the ID of the message concerned. The HTTP method decides what happens. As listed in the Zoom plugin's rest-api reference for Claude:

```
PUT    /im/chat/messages/{message_id}   editChatbotMessage
DELETE /im/chat/messages/{message_id}   deleteAChatbotMessage
```

He uses PUT, operation ID `editChatbotMessage`, with the ID of the message that named the wrong room. For the duplicate he uses DELETE, operation ID `deleteAChatbotMessage`, with that message's ID. Since the URL pattern is identical for the two operations, the method is the thing to double-check. Both paths follow the base URL `https://api.zoom.us/v2`.